Someone who wants legal research inside an AI assistant, drawn from the Aptus.AI legal platform, can find a plugin for that purpose in the Claude marketplace. The capability it currently supplies is NextOS's legal research, with answers that carry quotations and links to the full text on Aptus.AI. That marketplace listing goes by the name Aptus.AI - NextOS.